**`compaction` and `CompactBeforeNextTurn()` in the Anthropic C# SDK**

`compaction` is a beta parameter that the Anthropic C# SDK added in version 12.48.0 (2026-09-15), together with signed compaction blocks, which were also in beta. `CompactBeforeNextTurn()` is a method on the SDK's tool runner. It came three days later, in version 12.49.0 (2026-09-18), so 12.48.0 has the parameter and the blocks but not the tool runner method.